A full meeting admits more people only if the host increases capacity, and the Zoom Meeting SDK for Web reports it as `4005` MEETING_CAPACITY_REACHED. The host also has to act on a locked meeting, unlocking it before joins are allowed (`4006` MEETING_LOCKED). Nobody can join once a meeting has ended (`4004` MEETING_ENDED). A rejection by information barriers is taken up with the admin, who handles the policies (`4007` REJECT_BARRIERS). This guidance comes from the error-code reference in the Zoom plugin, a Claude plugin for Zoom integrations.